Tomás, a game developer at a studio, set up an MCP server that runs on his own workstation. To check on it he runs `claude mcp list` in Claude Code and reads:

```text
Your organization blocks MCP servers that run on this computer unless your admin allows them.
```

He starts looking for a typo in his configuration, but the message points elsewhere. It appears when the **Allow local MCP servers** switch is off in the Enterprise Admin Console. Claude Code shows it in response to `claude mcp list` on v2.1.335 or later. As the wording says, servers that run on the user's computer are blocked unless an admin allows them, so Tomás's next step is to ask the administrator who manages that console.